Marisol runs a four-person wealth practice and keeps hearing about an AI tool made for firms like hers. Before raising it with her partners, she wants to know what they would actually be adding: another program to open each morning, or some specially built model.

Claude for Financial Advisors is neither of those. Anthropic describes it as a plugin, meaning a bundle of skills, that is installed from the plugin directory in Claude. It is not a new model and not a separate app, so Marisol's team would use it inside Claude. The plugin is tuned for an advisory practice. It brings connections to the systems advisors already use, ready-made workflows for meeting prep, follow-up, portfolio reviews and compliance checks, and a guided setup. To get it, Marisol opens the plugin directory in Claude and installs it there.